**Are all `org:admin` tokens equivalent?**

*New to this. I can manage Workload Identity Federation from my laptop login. Will a CI job's token be able to do exactly the same things?*

No. The Claude Admin API endpoints for Workload Identity Federation (WIF) accept an OAuth token with the `org:admin` scope, and the two ways of getting one carry different permissions.

A token from your own interactive login acts as a user. A federated token, which a CI or automation workload receives by exchanging its identity token, acts as a service account. The federated kind cannot perform every WIF management operation, so a call that succeeds under your login is not guaranteed to be allowed from the pipeline.